**Worked example: reading a `drop_block` replay**

A team runs a coding assistant on Claude Fable 5.1 through the Claude API. The model has preserved thinking, so a thinking block must be replayed behind the same conversation that produced it. The team replays test conversations with `drop_block`, which drops blocks that fail, and inspects three results.

*Conversation A* uses keep-tail compaction: old turns become a summary and recent turns stay verbatim. The `prefix_binding_mismatch` entries fall on the recent turns, because their thinking was written with the full history present.

*Conversation B* uses background compaction, where a summary is prepared off the critical path and substituted later. All turns produced above the swap point fail. As with A, no append-only client-side form exists without the `compact-2026-09-04` beta.

*Conversation C* moved to a model that cannot read its earlier blocks and shows `model_binding_mismatch` entries. The team does not file a bug, since these are expected, unbilled and have not caused a 400 in any test to date. They go on their own line of the report as lost reasoning, outside the prefix count that measures history edits.

For A and B, the replay tells the team what its compaction costs, so a rewrite is a choice to weigh. Suppose the team keeps both schemes. An engineer asks whether stripping thinking from retained turns would save more reasoning than `drop_block`. It would not: the loss is identical, and the difference is an explicit strip versus one request field.

Finally, suppose one deployment sits on a platform without the preserved-thinking controls. This replay cannot be run there. When the check returns a 400 on that platform, the app strips thinking and retries, and it records and persists the strip.